**`~/.claude.json` corruption with no `cp` line, or a repeat error**

`~/.claude.json` needs manual repair when Claude Code's corruption output includes no `cp` restore line, or when the error comes back after you run that line. If the file still has your configuration, fix its JSON. If you can't, copy another `.claude.json.backup.<timestamp>` file from `~/.claude/backups/` over it when one exists, or rename it. Renaming has a cost: with no file at `~/.claude.json`, Claude Code starts with default settings and none of what the file held.